**Q: We allowed "Skip all approvals" in Claude Desktop, but Claude in Chrome still asks about websites. Did we configure it wrong?**

Probably not. Claude Desktop v20.3155.1 (2026-12-24) added the boolean managed key `skipApprovalsEnabled`, which allows "Skip all approvals" mode. In JSON configuration it sits under `workspace`:

```json
{
  "workspace": {
    "skipApprovalsEnabled": true
  }
}
```

Claude Desktop v20.10192.0 (2026-12-29) extended the key so that, in tasks, it also covers Claude in Chrome. Website questions were left as an exception. Claude still asks about websites in Claude in Chrome unless two conditions hold together: `autoModeEnabled` is `true`, and the model supports Auto mode. If either one is missing, the website prompts continue.